Doubt about whether an outcome is achievable is no reason to hold back a request. Stating the desired result lets the agent respond with whatever the job calls for, which could be a new file, a scheduled meeting, or reasoning through an idea together. This is how the proactive agent Claude Duet operates after a person has connected their apps. People delegating this way should know that an approval request is not guaranteed: asking before important steps is part of Claude Duet's design, yet there will be times when it acts without asking first.